# How to check whether Pyvar Arch Data Ingestion matches a task

A developer browsing the Claude plugin marketplace on claude.com can compare a task against the listing for Pyvar Arch Data Ingestion in four steps.

**Step 1: Open the listing.** The plugin's marketplace address ends in the slug `pyvar-arch-data-ingestion`, under `claude.com/marketplace/plugins/`.

**Step 2: Read the label.** Pyvar Arch Data Ingestion is shown as "Anthropic verified" on its page.

**Step 3: Compare the task with the described coverage.** According to its listing, the plugin covers five subjects. Each question below corresponds to one of them:

- Does the work involve Parquet?
- Does it use Arrow IPC?
- Is PyArrow part of it?
- Does it call for a Polars lazy scan?
- Does it need schema validation?

A yes to any of these means that the task touches a subject named in the plugin's description. For example, a task that combines Parquet with schema validation matches two of the five, and one that also uses a Polars lazy scan matches three.

**Step 4: Follow the link.** Beside the words "Plugin source", the listing offers a "View source" link.